A revenue operations analyst opens his company's customer records and finds gaps everywhere: contacts without emails, blank phone fields and accounts with no company details. Fixing them by hand would take weeks.

CRM enrichment in the Lusha plugin for Claude is built for this job. A CRM is the system where a team keeps its customer records, and enrichment means filling in what is missing. The plugin fills missing emails, phones and firmographics, the descriptive facts about a company. It then pushes the records to Salesforce, HubSpot, Zoho, Pipedrive or SalesLoft.

Some records may have no match in Lusha's database. Waterfall enrichment handles that case by adding other sources when Lusha has no match. The analyst asks Claude to enrich the incomplete records and push them to his team's system, which happens to be HubSpot.